**Q: Our Slack admin generated a Claude Tag pairing code this morning. I pasted it into the setup console after lunch and got "Claim code is invalid, expired, or already used". Can we reactivate it?**

You need a new code. A pairing code, which Claude issues in reply to `@Claude connect` to link the Slack workspace to your Claude organization, lasts 15 minutes and works only once. A code from this morning has expired, and a code that was already used is rejected with the same message. Have the Slack admin send `@Claude connect` again, then paste the fresh code into the console right away so that it arrives within the 15 minutes.